"Coverage seems decent" was the whole of a developer's note about 48 test questions for an astronomy club's Claude-powered observing guide. The club secretary, who has to approve them, can neither agree nor disagree with that.

The Claude API skill's build-eval workflow (`/claude-api build-eval`) requires any observation about an eval's input set, the test cases that the app will be graded on, to be quantitative. That means counts, named cases and measured scores in place of verdicts like "looks reasonable."

The rewritten note says that 31 of the 48 questions concern planets, 3 concern telescope setup, none mentions the southern sky, and cases `a12` and `a30` are near-duplicates. The note accompanies the full list of questions and does not replace it. Where the developer needs her to label a particular case, the relevant lines are quoted in the question itself.